**Why two conditions in this filter? One seems plenty.**

Reviewing Python for the Claude API's computer use tool (`computer_toolset_20260801`):

```python
for block in response.content:
    if block.type != "tool_use" or block.toolset_name != "computer":
        continue
```

**Answer:** Each condition removes something different. The `type` test passes over blocks that aren't tool calls, and the `toolset_name` test passes over calls that belong to another tool. A computer action is a block where `block.type == "tool_use"` and `block.toolset_name == "computer"` both hold. The member name alone isn't enough, because the browser use toolset shares names such as `screenshot` and `key`. Watch the `continue`, though: skipping everything else works only while the computer toolset is the sole declared tool. Once you add another, route its calls at that point.